**How to actually revoke access to a shared Claude project**

On a Team or Enterprise plan, a person who wants a colleague off a shared Claude project needs to remove that colleague in the project's sharing settings. Putting the project away will not do it. The colleague's membership and permission level survive, along with the project knowledge, and all of it returns unchanged once the project is made active again. That preservation is how archiving behaves.